**Q: So I think I installed the thing that lets my coding agent build MCP Apps, but I can't tell whether it worked. How do I check?**

Ask the agent. Type this into your AI coding agent:

```
What skills do you have access to?
```

If the MCP Apps skill is installed, `create-mcp-app` should appear among the available skills. Look for that exact name, even if you installed through Claude Code with `/plugin install mcp-apps@modelcontextprotocol-ext-apps`, where the name in the command is `mcp-apps`. The question also serves after an install through the Vercel Skills CLI or a manual copy into the agent's skills directory. Once the name shows up, you can ask the agent to create an MCP App, an interactive UI application for the Model Context Protocol.